**The `instructions` field on a memory store entry**

The `instructions` field is a string on a `memory_store` entry in a Claude Managed Agents session's `resources` list, and it tells the agent what that particular store is for. Each entry can carry its own text, so a session with several memory stores (persistent file directories, in public beta) can describe each one differently. A read-only catalog store, shown here as an Anthropic Python SDK dictionary, might be labeled this way:

```python
{
    "type": "memory_store",
    "memory_store_id": catalog.id,
    "access": "read_only",
    "instructions": "Brand-wide product guidance. Consult before recommending items.",
}
```